**How to reduce a Claude Tag Bundle's domain access when additions are restricted**

Domain entries are one of the content types in a Claude Tag Bundle, alongside instructions, repositories, plugins, and credentials. Some organizations have restricted changes and can't add to a Bundle through the Claude Tag API (beta, Claude Enterprise organizations only). These steps show how such an organization narrows what a Bundle can reach.

1. **Don't update the entry.** The API answers any add or update of a credential or domain entry the way it answers a request that adds. An update that narrows or blocks access is treated the same.

2. **Decide whether you can live without the entry.** Deletion is the route that the restrictions leave open, but you might be unable to add the entry back.

3. **Delete it.** An organization that uses a customer-managed encryption key (CMEK) can still get a `403` here.

4. **Watch for `400` `bundle_attachment_not_supported`.** A Bundle attached to something unsupported, such as a project or an Enterprise Grid as a whole, accepts just one content change through the API: deleting a credential. A domain entry on such a Bundle has to be removed in claude.ai.

5. **Handle repositories and plugins separately.** They change by replacing a list. Send a list that only drops entries, because a restricted organization's request that both adds and removes is refused in full and nothing is removed.

6. **Expect that even a pure removal from those lists can fail.** With a restricted compliance configuration, such as zero data retention, it returns `403` `compliance_configuration_restricted`, like every `POST`. An organization using CMEK can get `403` as well.